Some organizations want only certain roles to have artifacts, the live web pages that Claude Code publishes to claude.ai, instead of one on-or-off choice for everybody. An Enterprise plan with role-based access control supports that finer scope. In claude.ai, the path is **Organization settings > Roles**: choose a role, edit it, and set its **Artifacts** permission. This per-role control supplements the toggle that covers the entire organization.